**The `Workspace not trusted` error from a Claude Code background session**

A script that launches a Claude Code background session can exit with `Workspace not trusted`. This happens when the directory is untrusted and there is no way to display the trust dialog. Typed at a terminal, the same command brings up the dialog instead, and accepting it lets the session begin. The check occurs ahead of every start or restart of a background session, and the command involved is `claude --bg`.